**Questions and answers: what Intuit, Klaviyo and Penny use Claude for**

*Where do these accounts come from?*
They are testimonials in Anthropic's article "Building commerce agents with Claude", which quotes companies serving shoppers, travelers, subscribers and merchants that build and run agents on Claude. Besides Intuit, Klaviyo and Priceline's Penny, the article includes statements from Wix, Zomato, Square, Visa and Accenture.

*What does Intuit mean by a "financial system of intelligence"?*
Intuit uses the phrase for what it says it is creating by combining frontier AI reasoning, including Claude, with its proprietary data, capabilities, intelligence and human expertise. Noting that millions of consumers, businesses and accountants run their finances on Intuit, the company says it is building highly personalized experiences that give customers a clear understanding of what is shifting in their business and why.

*What gap does Klaviyo say Claude closes?*
Every brand on Klaviyo, the company says, sits on more customer data and decisions than any team could act on by hand. Klaviyo credits Claude with turning consumer preferences and performance data into the insights, campaigns and personalization that drive revenue. In its description, agents do the complex analysis, design and decision making while businesses focus on their customers.

*What is Penny, and why was it built on Claude?*
Penny is an AI assistant for travel. It navigates flights, hotels, cars and dozens of competing options within a single conversation and surfaces the best options and best value. Its maker says it built the latest generation on Claude because, in its words, "that kind of reasoning is exactly what Claude models are good at."